A sales operations manager at a furniture wholesaler has started messaging Claude privately in Slack to draft quarterly summaries. She assumes those one-to-one chats are throwaway, unlike the busy team channels, and that the greeting she got on day one left no trace.

Claude Tag, which is Claude working inside a Slack workspace, handles both kinds of conversation alike. A direct-message conversation with Claude is stored on Anthropic's side the same way as a channel thread: as a session with a transcript, the record of that conversation's work, together with the notes Claude keeps for that conversation.

The first greeting is stored too. When a member first opens a direct message with Claude, the welcome Claude writes suggests channels based on the member's recent public-channel activity. That welcome runs as a short session and is stored like any other session.